**`clear_at: "next_user_message"` on a system message**

The `clear_at` field, set to `"next_user_message"` on a `system` entry in the `messages` array, makes that entry a turn-scoped system message. Claude follows the instruction until the next user message, and it lasts no longer than that. The feature is in beta on the Claude API. Anthropic's Python example enables it by listing `mid-conversation-system-clear-at-2026-08-21` in `betas`, and appends the message like this, where `REMINDER` is a string holding the instruction:

```python
messages.append(
    {
        "role": "system",
        "content": REMINDER,
        "clear_at": "next_user_message",
    }
)
```